`MessageCreateParams.builder()` begins a Messages request in the Anthropic Java SDK for the Claude API. A basic request chains three calls, `maxTokens`, `addUserMessage` and `model`, and finishes with `build()`. Both `MessageCreateParams` and `Model` are imported from the package `com.anthropic.models.messages`.

```java
import com.anthropic.models.messages.MessageCreateParams;
import com.anthropic.models.messages.Model;

MessageCreateParams params = MessageCreateParams.builder()
    .maxTokens(1024L)
    .addUserMessage("Hello, Claude")
    .model(Model.CLAUDE_OPUS_5_6)
    .build();
```